**Worked example: finding a file that vanished from the Claude API**

Priya uploaded a file while signed in to her team's development workspace. A week later the file no longer appears when she looks for it with `ant`, the Claude API's CLI.

Her first step is to check where she is signed in:

```sh
ant auth status
```

The active workspace turns out to be production. That matches the usual explanation for a missing agent, session or file: the token in use belongs to a different workspace from the one that created the resource. Tokens from an interactive login cover one organization and at most one workspace, and the API hides whatever lies outside that workspace.

She edits her existing profile, the named record of settings and tokens called `work`:

```sh
ant profile set workspace_id wrkspc_01... --profile work
```

The file is still absent. The command updated the profile's config, just as it could update `base_url` or `organization_id`, but her token was issued earlier and `ant profile set` doesn't rebind it. She logs in again to mint a token for the development workspace:

```sh
ant auth login --profile work
```

Now the file is visible. Since she moves between both workspaces, she adopts one profile per workspace. `ant profile set` can't make a new profile, so she creates `prod` by logging in under that name, then reactivates `work`. For occasional production commands, either form below applies `prod` once and keeps her default as it is:

```sh
ant --profile prod models list
ANTHROPIC_PROFILE=prod ant models list
```